**Q: Our organization reached its Claude Code settings history limit and we're waiting on support. A colleague says we can usually still change the managed settings mode in the meantime. Is that true?**

Your colleague is right, with one exception. Changing the mode still works unless the change would copy the organization settings into a new default. Several other operations in the beta Claude Code Managed Settings API are refused once the organization reaches this limit, which caps stored versions of its settings documents: creating or deleting RBAC Group settings, creating or clearing the default settings, and reordering the groups. The mode is changed through the configuration endpoint:

```
POST /v1/organizations/claude_code/managed_settings/configuration
```

The error code for this limit is `settings_history_limit_exceeded`, returned with HTTP 400.